A Claude Tag setting changed by hand usually doesn't last when Terraform manages that Slack channel or workspace. Most changes made outside Terraform are undone the next time someone runs `terraform apply`. This holds for the `anthropic_beta_claude_tag_*` resources in Anthropic's Terraform provider, which use the beta Claude Tag API for Claude Enterprise organizations only. A team that would sooner block most such edits up front than have them reverted afterward can use Claude Tag read-only mode.